**"Switch to a CA that setup added": when to check**

"Switch to a CA that setup added" is the Claude Enterprise MCP tunnel procedure to consider once setup has run with a new setup token. Check whether the install needs it, except when setup interrupted a certificate authority (CA) replacement. The procedure applies if the install worked before and an Owner (Owner or Primary Owner) finds that setup added a new CA under **Certificates**, which means the stored CA was lost. Research preview tunnels need release 3.0.0 or later.